**Q: I've been told to update "the allowed hosts" in Claude Desktop so our Git repos work over HTTPS, but I can't figure out where that list lives. Where do I look?**

The location depends on your deployment.

* **Claude for Government**: open the admin portal and go to **Settings > Config > Sessions and access > Allowed network hosts**. This list can differ by organization and directory group.
* **Claude Desktop on third-party (3P)**: find `allowedEgressHosts` in your configuration, which may appear under its earlier name, `coworkEgressAllowedHosts`. In the Enterprise Admin Console, the path is **Organization settings > Desktop 3P > Capabilities > Allowed egress hosts**.

That's the list to review as users move Azure DevOps or AWS CodeCommit from SSH to HTTPS, since Git over SSH to those services will stop working in chats and tasks. Be ready by January 4, 2027.